**Locating the system prompt and messages of a session thread**

Looking for the system prompt on a later turn of a Claude Managed Agents thread? Go back to the thread's first turn span, where OpenTelemetry traces with Full content (the mode that includes prompts and responses, not the default) keep it in `gen_ai.system_instructions`. What the agent produced in a turn, meaning its messages, tool uses and tool results, is under `gen_ai.output.messages`. What it received, including your messages and tool results, `system.message` events and other threads' messages, is under `gen_ai.input.messages`.